The proxy message `IP validation failed: <ip> is not a private address` tells you where an upstream MCP server's hostname resolved: outside the RFC1918 ranges (`10.0.0.0/8`, `172.16.0.0/12`, `192.168.0.0/16`) that an MCP tunnel proxy on Claude Platform (research preview) allows by default. When the reported address is legitimate, add the narrowest CIDR that covers it to `upstream.allowed_ips`. That setting replaces the default, so also list the private ranges your other upstream servers use.